A cloud applications administrator at a university keeps a checklist for reviewing the security setup of each online service, and Claude is the one she still inspects manually. She also can't tell which AI agents are in use. Grip Security integrates with the Claude Compliance API to deliver three things for Claude: SSPM checks, remediation, and AI agent visibility. SSPM stands for SaaS security posture management.

The Compliance API lets security platforms monitor Claude activity and is available to Claude Enterprise plans and Claude Platform customers. In a Claude Enterprise organization, she asks the Primary Owner to enable it from Organization settings > API; Owners can see that page but not the toggle. An access key is created by clicking "+Create key" under Keys, and the Grip Security setup guide explains how to connect.